`compaction_content_mismatch`, `compaction_signature_invalid` and `compaction_tool_changes_mismatch` are HTTP 400 codes from the Claude Messages API's checks on a `compaction` block that a client sends back to `POST /v1/messages`. `compaction_content_mismatch` means the block's `content` differs from the text its `signature` recorded. `compaction_signature_invalid` means the `signature` does not verify. `compaction_tool_changes_mismatch` means the block's `tool_changes` differs from what was returned with the block.